`error.type` is the field that the partner-built Zoom plugin's error-handling example (anthropics/knowledge-work-plugins) inspects when `recordingClient.startCloudRecording()` fails in the Zoom Video SDK for Web. A value of `'INVALID_OPERATION'` means recording is not available or is already in progress, and `'INSUFFICIENT_PRIVILEGES'` means the user doesn't have permission to record.

```javascript
try {
  await recordingClient.startCloudRecording();
} catch (error) {
  if (error.type === 'INVALID_OPERATION') {
    // Recording not available or already recording
  } else if (error.type === 'INSUFFICIENT_PRIVILEGES') {
    // User doesn't have permission to record
  }
}
```